**If language models start writing and refining their own skills, won't a registry like skills.sh lose its purpose?**

Andrew Qu doesn't think so. Qu is Vercel's Chief of Software and built skills.sh, a registry on top of Anthropic's open Skills spec where developers discover and install agent skills. When Anthropic asked whether LLMs authoring and improving skills changes what such a registry is for, he answered, "I don't think so." He said the development is in line with how he designed skills.sh from day one, because he always imagined skills as "a kind of mutable knowledge." He pointed out that every install from skills.sh produces a local copy, and that he had watched people edit those copies to fit their codebases.